`talent-scan`, a command in the chief of staff agent example of Anthropic's `anthropics/claude-cookbooks` repository, ends its prompt by telling Claude to give specific recommendations on four hiring decisions:

```
Provide specific recommendations on:
- Senior vs. junior hiring mix
- Remote vs. in-office strategy
- Compensation packages
- Interview process optimizations
```

Two of the four are framed as comparisons, senior against junior hires and remote against in-office work. The remaining two concern compensation packages and optimizations to the interview process.